**Decision guide: is the Claude Academy course on building an MCP server right for you?**

Claude Academy offers a course at academy.claude.com/courses/build-an-mcp-server. MCP is the Model Context Protocol, and an MCP server is what connects Claude to an API. Four questions show whether the course matches your situation.

*Are you a developer who wants to connect Claude to an API?* That is the audience the course is written for.

*Does the API already exist?* The course shows how to build an MCP server for an existing API, and one that your own team built is a typical case. If you have such an API and want Claude to use it, the subject matches your goal.

*Do you have the background?* Two prerequisites apply. You should be able to read Python, and you should have called an HTTP API at some point before. If either one is missing, you don't yet meet what the course expects.

*Does the format suit you?* The lessons follow a fictional company as it builds an MCP server that lets staff book meeting rooms by asking Claude. You don't download anything and you don't run anything, so the course works for someone who wants to learn by following an example through from lesson to lesson.

A developer who answers yes to all four questions fits the course as it was designed.